**Stopping two deployments from running at the same time**

To keep a second deployment from starting while one is underway, a pair of Claude Code slash commands can share a lock file. The starting command tests `if [ -f .claude/deployment.lock ]`. When the file is present, it says a deployment is already in progress, advises waiting or running `/deployment-abort`, and exits. When it is absent, the command creates the lock and deploys. The finishing command clears the way for the next run:

```markdown
---
description: Complete deployment
allowed-tools: Write, Bash
---

Deployment complete.

Removing deployment lock...
rm .claude/deployment.lock

Ready for next deployment.
```

The plugin-dev command-development skill from Anthropic calls this Workflow Locking in its advanced-workflows reference.